**The state Medicaid policy crawl in Anthropic's fraud-detection skill**

Anthropic's GitHub repository anthropics/healthcare contains a healthcare plugin whose fraud-detection skill turns claims data into referral packets for investigators. Within that skill, the file `state-policy/CRAWL.md` gives Claude instructions for cataloging the provider-policy documents that state Medicaid agencies publish.

The crawl is called from `/loop` and is self-paced. One pass of the loop is called a tick, and a tick handles exactly one state. It discovers that state's Medicaid provider-policy index, scrapes the policy-PDF links in Chrome, writes a config file named `<state>.json`, and flips the state's row in a checklist.

That checklist, `STATES.md`, decides both what comes next and when to finish. Claude reads it at the start of a tick and takes the first row still marked `[ ]`. When no such row is left, the crawl is complete and the loop stops.

The loop collects links, not files. Downloading PDFs during a tick is ruled out, because that work belongs to the script `fetch-reference.js` once the configs exist. Two further limits keep ticks short. A state that demands a login or registration to see its manuals is noted as "login-gated" and skipped. No state gets more than 5 minutes, so a maze-like site yields only its index URL and a note.

The planned result is 51 `<state>.json` configs and a filled-in `STATES.md`. After that, `fetch-reference.js` gets a single `state-policy` handler, which reads `state-policy/*.json` and fetches every `docs[].url` into this location:

```
data-cache/reference/<q>/policy/<state>/<slug>.{pdf,txt}
```